A tutor builds a practice question with `1/2` as the key and `50%` as a wrong option. Another of his questions marks one order of multiplication correct and the reverse incorrect. His student disputes both.

By the standards of Anthropic's k12-check-for-understanding skill, which builds short formative math checks, the student has a case each time. The skill holds that factor order is a convention, not a fact. Because `a × b` and `b × a` are the same number, both are defensible unless the stem, the question text, says which factor names the group count.

Equivalent forms are likewise one answer. The skill describes `1/2`, `0.5`, `2/4` and `50%` as one answer "wearing four hats", so two of them among the options means two correct answers. The skill has Claude check for both problems in Gate A, its test for exactly one defensible answer.